Choices like theme, editor mode and verbose are written to `~/.claude/settings.json` as of Claude Code 2.1.119. From that release they also take part in the override precedence among project, local and policy settings. The behavior covers the settings that a user changes through Claude Code's `/config` command, of which those three are examples.